**Why prompt scaffolds make poor control points**

Elaborate scaffolds with meticulous prompts become obsolete as models grow more intelligent and gain more degrees of freedom. Security teams that rely on them as controls will find them removed from agents in later generations of internal applications, and no control point will remain. For this reason, a new security program should target the model's capabilities six months ahead rather than its present ones, since a program built for today is already behind at launch. This advice comes from Anthropic Deputy CISO Jason Clinton in "Zero risk isn't the job: a CISO's guide to agentic AI."